**Prompting guidance shared by Claude Fable 5.1 and Claude Mythos 5.1**

Anthropic describes behavioral differences and prompting patterns for Claude Fable 5.1 and Claude Mythos 5.1 together. The topics include effort, progress updates, tool-call batching, conversation history, writing style, subagents, and vision. The patterns are meant to be applied by symptom: pick the one that matches what you observe. No rewrite is needed up front, since prompts written for Claude Fable 5 should perform well on Claude Fable 5.1 without changes.